Zoom SDK JWT signatures, used for Meeting SDK and Video SDK authentication, should be generated server-side. That is the recommendation in the best-practices table of the Zoom plugin's authentication reference, in Anthropic's knowledge-work-plugins GitHub repository. The table pairs the practice "Generate server-side" with the instruction "Never expose secrets in client code".